The README of the `ip-legal` plugin in Anthropic's claude-for-legal repository advises: "Connect a research tool first — the citation guardrails depend on it." The plugin works without such a tool, but two things change. Every citation is tagged `[verify]`, and the reviewer note placed above each deliverable records that sources weren't verified. With a research tool connected, the plugin does more of the verification for the user.